A fundraiser at an animal shelter measures the charity's website with Savri, a web analytics platform. She wants to count completed donations as a conversion and clear out an old target from last year's campaign, and she would prefer to ask Claude to do it in chat.

The Savri Claude Connector offers three tools for conversion goals and a matching three for properties:

```
savri_list_goals
savri_create_goal
savri_delete_goal

savri_list_properties
savri_create_property
savri_delete_property
```

Each set follows the same pattern of list, create and delete. For her task, `savri_list_goals` shows the existing goals, `savri_create_goal` adds the donation goal and `savri_delete_goal` removes the outdated one. Savri grants read and write scopes separately at consent time, and Claude only accesses sites she already has access to in Savri.